**The gateway never saw the request**

Students at a language school report that the conversation practice agent sometimes stops without answering. The app's events show a `session.error` of type `model_request_failed_error`, yet the company's model gateway recorded no call at that moment. The agent runs on a self-hosted Claude Managed Agents server with the `oauth_exchange` supplier, which gets each gateway token from two services: the school's HTTP callback and its OAuth token endpoint.

A failure at either of those ends the turn with this error type. The reason is written to the server log, so the developer searches for lines that contain:

```text
credential supplier failed
```

The matching line gives the reason for the failure. Only the turn ends, and the session stays usable. The app can keep the same session and let the student send another message once the callback or token endpoint is working again.